A QA engineer reviewing a colleague's one-click email script asks what the user gets back if something breaks halfway, and how a good run reports itself.

The action-creator skill in Anthropic's Email Agent Demo gives a pattern for the `handler`, the function that executes an action. The work goes inside try-catch. On success, the handler calls `context.notify` and returns `success: true` with a `message`; `data` and `refreshInbox: true`, which refreshes the inbox afterward, are optional. On failure, it logs the error and returns `success: false` with a failure message.

```typescript
export async function handler(
  params: Record<string, any>,
  context: ActionContext
): Promise<ActionResult> {
  try {
    context.notify("Action completed successfully", {
      type: "success",
      priority: "normal"
    });
    return {
      success: true,
      message: "Action completed successfully",
      data: { /* optional structured data */ },
      refreshInbox: true
    };
  } catch (error: any) {
    context.log(`Action failed: ${error}`, "error");
    return {
      success: false,
      message: `Failed: ${error.message}`
    };
  }
}
```